Sending one greeting to `claude-opus-5-6` from C#, with no beta features, takes three imports, a client and a single awaited call. The Anthropic C# SDK wraps the user's text in a `UserMessageParam`, and the minimal Claude API request sets `MaxTokens` to 1024. All of it is passed as `MessageCreateParams` to `client.Messages.Create`:

```csharp
using System;
using Anthropic;
using Anthropic.Models.Messages;

AnthropicClient client = new();

var message = await client.Messages.Create(new MessageCreateParams
{
    Model = "claude-opus-5-6",
    MaxTokens = 1024,
    Messages = [ new UserMessageParam { Content = "Hello, Claude" } ],
});

Console.WriteLine(message);
```